**When does Anthropic's access to an EFS bucket get removed?**

Last. An organization that no longer wants its own Amazon S3 bucket used by Enterprise Frontier Safeguards (EFS, in beta on Claude Platform) takes away Anthropic's access only after three earlier steps. It begins by detaching the bucket from every workspace that uses it. It then holds on to the bucket during the draining period. Third, it deletes the record that Anthropic keeps of the bucket, called the External Storage. Those three steps plus the access removal make up the Admin API sequence for stopping use of customer-owned storage.